**I added my MCP server to Claude by URL. My tool returns a file, Claude never shows it, and my logs have no errors. What's wrong?**

The connector isn't linked to a directory listing. Claude only transfers files (uploads to your tools and downloads from them, through the experimental `io.modelcontextprotocol/files` extension) for connectors that people add from the Connectors Directory, and the address they connect to has to match an address on your listing exactly. Adding the server by URL doesn't create that link.

With an unlinked connector, Claude sends it no files and strips any files out of its tools' results. Your server gets no error when this happens, which explains the clean logs. Add the connector from the Connectors Directory and test again.